**Found `"keybindingFlavor": "readline"` in a teammate's old Claude Code settings. What was that for?**

It changed how `Ctrl+W` behaved in the prompt. In Claude Code v2.1.238 through v2.1.260, setting `keybindingFlavor` to `"readline"` made `Ctrl+W` delete back to the previous whitespace instead of only the previous word. The other accepted value was `"classic"`, and the key was unset by default.

```json
{
  "keybindingFlavor": "readline"
}
```

That switch no longer does anything. Since v2.1.261 the key has been deprecated and has no effect, because the prompt's word-editing keys always follow readline conventions, as in Bash. Claude Code still accepts the key, so your teammate's file remains valid.